**The `download` declaration and what to do without it**

`download` is the setting that a client can declare in a `tools/call` request's `params._meta` to show that it supports getting files under the experimental `io.modelcontextprotocol/files` MCP extension. When a call to a Claude connector lacks it, the server responds without a download target, the object that says where Claude gets a file. The result's `content` says that no file was delivered and, if the server can say, where the user can get the file. A tool that can't work without the download doesn't run, and the server returns error `-32021`.